**What forms can an advisor result take?**

*Hi all, I'm new to the advisor server tool in Claude's beta Messages API. I wrote a handler that always reads `content.text`, but I suspect that isn't safe. What else can be in there?*

Your suspicion is correct. An `advisor_tool_result` block requires `content` and `tool_use_id`, accepts an optional `cache_control`, and has three possible kinds of `content`:

- `advisor_result` has `text` and an optional `stop_reason`.
- `advisor_redacted_result` has `encrypted_content` and an optional `stop_reason`.
- `advisor_tool_result_error` has an `error_code`.

Only the first has a `text` field, so branch on the inner `type`. The readable variant looks like this:

```json
{
  "type": "advisor_tool_result",
  "tool_use_id": "srvtoolu_abc123",
  "content": {
    "type": "advisor_result",
    "text": "Check the failing test first."
  }
}
```